A one-person analytics consultancy now has an agent that works, and its owner wonders whether the project is unfinished because there is no dashboard or app around it.

Anthropic's launch-your-agent skill for Claude Code treats those as two different questions. What it builds on Claude Managed Agents is the worker. How the founder or their users talk to that worker afterwards is a separate, deliberate choice, captured in interview question Q8 ("Who uses this — just you, your team, or your customers? And where do they interact with it?") and written into NEXT-DIRECTIONS, the plan for later versions.

There are three options: terminal-only, an internal surface, or productized inside the founder's own app. For a solo founder like him, the skill calls terminal-only "legitimate and complete". The scripts, `ant` and the Console are his interface, with nothing more to build.